A bus fleet's maintenance assistant started returning 400 errors after a cleanup change. Once a long engine diagnostic finished, the new code removed the diagnostic tool from `tools` so that Claude wouldn't run it twice, and it also pruned old messages.

The diagnostic was an async call on the Claude API: answered first with a running result, then with late results. Such calls limit what can be removed:

- While the call runs, keep the call and all its results in `messages`.
- After it ends, keep the call and its first result for as long as `messages` contain a later result of that call.
- Keep the tool's definition in every later request of the conversation, even after the call has ended. Without it, the request returns a 400 error.

To stop Claude from calling the diagnostic tool again, use mid-conversation tool changes.